Money can leave a LinkedIn ad account without return when campaigns and ads carry cost but bring no leads or conversions, or when spend goes to job titles, seniorities and companies that fall outside the ideal buyer. Finding these cases is the stated purpose of one skill in the Claude marketplace plugin LinkedIn Ads Skills by PaidSync.ai, and that skill is named `linkedin-wasted-spend`.